**Q: When somebody clicks "Add" on my Zoom App in the Marketplace, where do they get sent, and what has to be in that URL?**

That click starts the web-based OAuth flow used for the initial install. According to the Zoom Apps SDK OAuth reference in the partner-built Zoom plugin (Anthropic's knowledge-work-plugins repository), the user goes to Zoom's authorize endpoint with six parameters:

```
GET https://zoom.us/oauth/authorize
  ?client_id=YOUR_CLIENT_ID
  &response_type=code
  &redirect_uri=YOUR_REDIRECT_URI
  &code_challenge=CHALLENGE
  &code_challenge_method=S256
  &state=RANDOM_STATE
```

Here `code_challenge` carries the PKCE (Proof Key for Code Exchange) challenge, `code_challenge_method` is set to `S256`, `response_type` is `code`, and `state` is a random value that your backend validates when Zoom redirects back.